**I exported my key as `CLAUDE_API_KEY`, and I expected the SDK to detect it. Did I get the name wrong?**

Yes. The variable that gets read automatically is `ANTHROPIC_API_KEY`, and both the Anthropic SDK and `ant`, the Claude API's command-line tool, look for that exact name. Your Claude API key is the value that starts with `sk-ant-`:

```bash
export ANTHROPIC_API_KEY="sk-ant-..."
```

With it set, a Python client built as `anthropic.Anthropic()` needs no key argument. Keep in mind how far `export` reaches: it sets the variable for the current shell session only, so run your program from that same shell. Making the key available in every new shell, or setting it on Windows, is covered on the CLI authentication options page.